**Q: My understanding is that the Kemory Plugin for Claude comes with just one skill, about using memory, and no slash commands. Is that right?**

No, it has more than that. The Kemory Plugin's Claude marketplace listing shows two skills and two commands. The skill you are thinking of is `kemory`, which covers how to use Kemory persistent memory well. The second skill, `kemory-setup`, gets Kemory connected after installation and diagnoses connection problems. As for commands, `/login` signs you in to Kemory in the browser, and `/status` checks whether Kemory is actually working. So the full count is two skills, `kemory` and `kemory-setup`, and two commands, `/login` and `/status`.